A developer at a tutoring company has built a service that should hear about Zoom activity as it happens, over a connection that stays open. It misbehaves, and she wants a short checklist before reading pages of documentation.

The partner-built Zoom plugin for Claude, kept in Anthropic's knowledge-work-plugins GitHub repository, includes one. Its WebSockets troubleshooting guide, at `partner-built/zoom-plugin/skills/websockets/troubleshooting/common-issues.md`, offers quick diagnostics for Zoom WebSockets event subscriptions, which deliver Zoom events to an app over a persistent connection.

Three issues are covered: finding the WebSocket URL, disconnects and reconnect loops, and receiving no events. She matches her symptom to one of them. The URL entry explains why no universal address exists, while the other two entries each list common causes followed by fixes.